Support staff at a smart-thermostat maker ask an agent whether a customer's complaint matches a known firmware bug. Reading GitHub issues is the entire job, yet the developer finds that the agent was handed everything the GitHub server offers.

That is the default for the MCP connector in Claude Managed Agents (beta): an `mcp_toolset` enables all tools exposed by its Model Context Protocol (MCP) server. To narrow the set, the developer turns the default off with `default_config.enabled` set to `false`, then enables each wanted tool by its bare name in `configs`:

```json
{
  "type": "mcp_toolset",
  "mcp_server_name": "github",
  "default_config": { "enabled": false },
  "configs": [
    { "name": "get_issue", "enabled": true },
    { "name": "list_issues", "enabled": true }
  ]
}
```

This entry goes in the agent's `tools` array, alongside a server named `github` in `mcp_servers`. Only the two listed tools are then available.